**Lecture notes: what carries over when a second team gets its own project**

Consider a company that already uses Claude Models on Google Cloud (Anthropic managed), the Claude API that Anthropic operates and that a Google Cloud project gives access to. A second team arrives and needs access separate from the first team's.

**The unit of separation.** IAM roles are granted on a project and apply to all of its workspaces, so the new team gets a new Google Cloud project and not merely a workspace. No two projects share an Anthropic organization. The setup steps are therefore repeated in the new project, starting from step 2, where the services are enabled:

```bash
gcloud services enable claude.googleapis.com \
  anthropic-managed-claude.cloudpartnerservices.goog \
  --project=my-project-id
```

The later steps, including setting up the Anthropic organization, follow as they did the first time.

**Conditions to check again.** A first call from the new project depends on an active subscription and on organization setup having finished. The identity that makes the calls needs `roles/claude.user` granted on this project, plus Application Default Credentials. The team must also know its project ID and its workspace ID.

**Testing without an SDK.** The `ant` CLI can send the first request, but update it to the latest version beforehand. It learns the target from the `ANTHROPIC_GOOGLE_CLOUD_*` environment variables, and a version with no support for this offering ignores them. Such a version either fails with an authentication error or sends the request to the Claude API with another credential you've set up. Neither result tells the team whether the new project is ready.